A helper process on Tomasz's hosts overwrites `/run/proxy/header` with a new token every so often. His workaround is to restart the Claude Code self-hosted runner, which executes cloud sessions on his company's machines, each time the token changes so that outbound traffic keeps passing the egress proxy.

The flag for a token that another process rotates in place is `--proxy-authorization-file`. The runner reads the file for every connection to the proxy and uses the trimmed contents as the `Proxy-Authorization` header value, so each new connection carries whatever the file currently holds.

```bash
--proxy-authorization-file /run/proxy/header
```

`SELF_HOSTED_RUNNER_PROXY_AUTHORIZATION_FILE` is the matching environment variable, and the default is unset. The flag needs Claude Code v2.1.238 or later and either `HTTPS_PROXY` or `HTTP_PROXY`. It can't be combined with `--proxy-authorization-command`. Self-hosted environments are in public beta on Team and Enterprise plans.